**Async tools and scheduled deployments during a rollback from 0.20.0**

*I'm new to running self-hosted Claude Managed Agents. We tried async tools and scheduled deployments on 0.20.0 and are redeploying the older release. Must I tear both down?*

The two are handled differently. Sessions that use async tools need action while 0.20.0 is still running: let each one finish, and then archive it. The reason is that such a session's turns can fail on the old release.

Scheduled deployments need no edits, and you can leave them in place. Be aware that they stop firing after the rollback and don't run until you upgrade again, so plan for the scheduled work not happening in the meantime.